**Q: Curious what real arguments look like. When the Claude tutorial's calendar demo gets a plain-English scheduling request, what input does the model produce?**

Ring 1 of "Build a tool-using agent" runs in Python on `claude-opus-5-6` with a tool named `create_calendar_event`. The user message is "Schedule a 30-minute sync with alice@example.com and bob@example.com on Monday, March 30, 2026 at 10am." The expected `input` of the resulting `tool_use` block prints as:

```text
{'title': 'Sync', 'start': '2026-03-30T10:00:00', 'end': '2026-03-30T10:30:00', 'attendees': ['alice@example.com', 'bob@example.com']}
```

In that output, `claude-opus-5-6` turns the date and "10am" into the `start` timestamp, sets `end` 30 minutes later, titles the event `'Sync'`, and puts both addresses in the `attendees` array.